An IAM user that gets renamed ends up with a different ARN but keeps the same unique ID. This matters when reading who created an Amazon Bedrock memory store, because the recorded ARN is the one the user had when the request was made. In the Anthropic Terraform provider, the request-time ARN is `arn` and the unique ID is `iam_user_id`, both nested under `created_by.iam_user_actor` of `anthropic_beta_bedrock_memory_store`.